The header value `search-results-2025-06-09` carries a June date, but the beta that it unlocked launched on July 3, 2025. It enabled search result content blocks, the Claude Platform feature that provides natural citations for retrieval-augmented generation (RAG) applications. On August 8, 2025, search result content blocks left beta on the Claude API and Vertex AI, and requests on those two platforms no longer required the header.